**Plugins for Claude**

Plugins for Claude are packages that hold MCP connectors, Agent Skills, or both. A plugin therefore does not need both kinds of component, since either one alone is enough. Anthropic's September 25, 2026 post "Build plugins for Claude" calls plugins the main way for third-party developers to build extensions for Claude.